A school district's IT team has an agent that diagnoses classroom Wi-Fi trouble by pinging access points, reading switch logs and checking device lists. Believing that Claude reasons only once, at the very start, the developer added an extra "reflect on this output" call after every check.

Interleaved thinking removes the need for those calls. Thinking is the reasoning Claude does before it answers, and when tools are involved it isn't confined to the opening of the response. Claude can also think after each tool result. If a ping succeeds but the log shows dropped connections, Claude has room to reconsider before choosing the next check.

One rule applies on the Messages API: when the app returns tool results, the thinking blocks are required. The developer adds the whole response to `messages` and sends those blocks unchanged, including any that have no text.